**Q: Sanity check, please. A project cost row came back with `"list_amount": "96000.000000"`. That's micro-dollars, right?**

No, the unit is cents. In a cost row from the beta Usage and Cost Analytics API report by claude.ai project and project tag (Claude Enterprise organizations only), `amount` and `list_amount` are both decimal strings counted in cents. Divide by 100 to get dollars:

```json
"cost": {
  "currency": "USD",
  "amount": "86400.000000",
  "list_amount": "96000.000000",
  "requests": 3120
}
```

Here `list_amount` is $960.00 USD at list prices, and `amount` is $864.00 USD after discounts and before any credits. If your organization is on a seat-based Enterprise plan, remember that usage covered by seats is left out of both numbers.